Given the version number of Claude Opus 4.1, 4.5, 4.6, 4.7 or 4.8, the link to that model's detailed documentation can be written from memory. Take the digit after the dot and place it after `claude-opus-4-`, then add `-system-card`. Claude Opus 4.5 yields https://www.anthropic.com/claude-opus-4-5-system-card, and Claude Opus 4.8 yields https://www.anthropic.com/claude-opus-4-8-system-card. The digits that fit are 1, 5, 6, 7 and 8. Each resulting document is a system card for that single model, such as the Claude Opus 4.5 System Card.